**How does my test script see what Claude answered in a self-hosted session? Do I poll the Anthropic API?**

No API call is needed when the script and the runner share a host. Claude Code runs a Stop hook when Claude finishes a turn, and passes it JSON on stdin that contains the final assistant message in the `last_assistant_message` field.

For testing a Claude Code self-hosted environment (public beta, Team and Enterprise plans), a capture hook on the test runner appends that message to `$E2E_REPLY_DIR/<session_id>.txt`, where `E2E_REPLY_DIR` is a directory variable you export to the runner. Your test driver reads the file. The field is absent when the final turn had no text, such as a tool-use-only turn, and nothing is appended then.